**Q: Our company already scores risk with a formal numeric framework. Will the product-legal feature risk assessment give us modeled numbers to replace it?**

It won't. The feature-risk-assessment skill in Anthropic's claude-for-legal repository is qualitative and states that it doesn't do quantitative risk modeling. For each risk, it rates how likely the scenario is and how bad it would be as Low, Medium or High, with a written reason for each rating.

The skill addresses your situation directly: "If the company has a formal risk framework with numbers, use that — this is qualitative." Keep using your own framework for the numeric work, since the assessment is not designed to supply those figures.